**People keep saying "put it in the vault." What is a vault here, and do I re-upload my token for each session?**

In Claude Managed Agents (beta), a vault is a collection of credentials. You register it once and refer to it by ID from then on, so nothing is re-uploaded per session: you pass the ID in `vault_ids` when creating each one.

For authenticating to MCP (Model Context Protocol) servers, there are two credential types, `static_bearer` and `mcp_oauth`. Each credential carries an `mcp_server_url`, which is how it gets paired with a server the agent declares.

The agent definition itself holds only each server's type, name and URL. Keeping tokens in vaults leaves secrets out of that reusable definition and lets each session use its own credentials.